**Q: Beginner question: when people quote the data handling terms for Claude's web fetch tool, what kind of API call are they describing?**

They describe a call to `/v1/messages`, the Messages API endpoint, that includes the `web_fetch` tool in its `tools` list. A tool entry such as this one makes it that kind of request:

```json
{"type": "web_fetch_20250910", "name": "web_fetch"}
```

That is the endpoint listed as applicable for the tool's data handling terms. Under those terms, web fetch is eligible for zero data retention (ZDR), with restrictions for Covered Models, and it is not HIPAA eligible. Versions from `web_fetch_20260209` onward are also not eligible for Legacy ZDR or EFS ZDR by default, because they use dynamic filtering to trim fetched content with code.